A study-help chat app lets students type a shortcut such as `/quiz`, formats replies in a house style, and cuts off runaway conversations after a set number of turns. The app was built on the Claude Agent SDK, which handled slash commands, output styles and the turn cap. Its developer is porting it to Claude Managed Agents (beta), where Anthropic runs the agent loop and the app exchanges events with a session.

All three behaviors move into the app's own client code. Slash commands and output styles are applied at the two edges of the exchange: before the client sends a `user.message` event, or after it receives an `agent.message` event. The app can expand `/quiz` into a full instruction before sending and restyle the reply on arrival. The SDK option `max_turns` (`maxTurns` in TypeScript) is replaced by counting turns client-side.